A senior programmer doubts that AI coding agents will change her daily work and asks whether any skeptic has actually shipped something with one. The MacCoss Lab, home of the Skyline protein analysis software, offers a case. A developer there who had been skeptical of agentic coding tools built and shipped a new plotting extension, a mobilogram pane for visualizing ion mobility data, and credited Claude Code. Anthropic's article reports that Brendan MacLean's developers were barely writing code themselves, largely instructing Claude Code instead, and used it to autonomously generate automation scripts and MCP implementations. MacLean says: "I am seeing almost everyone taking on fun new features that they might have felt too buried in other work to attempt."